Your organization's existing workspaces have a job during an Enterprise Frontier Safeguards (EFS, beta) rollout on Claude Models on Google Cloud (Anthropic managed): they keep serving production traffic while the new workspace is verified. The handover comes no earlier than 10 minutes after the first new object arrives under `safeguards-data/slab/` in the organization's folder of the bucket. Up to that point the EFS workspace takes test requests alone. Where another workspace already feeds that bucket, check with the Anthropic account team before moving real traffic.